Entity resolution in the Claude Cookbook knowledge graph pipeline collapses surface forms, meaning the different names that documents use for one thing, into canonical nodes. `claude-sonnet-5-5` clusters the names using the descriptions produced during extraction as context. In the guide's Apollo program corpus, this approach mapped "Edwin Aldrin" to "Buzz Aldrin", a match that string similarity misses entirely.